An administrator is building a table for the help desk showing how long each piece of the Claude add-in's local data stays on a laptop. Two rows are still blank: the saved list of sensitivity labels, and all the miscellaneous items with no rule of their own.

For the first row, Claude for M365 keeps the sensitivity label list in local storage and removes it when the user signs out. Age matters too: a list that is 7 days old is removed the next time the add-in reads it, so it can sit longer if the add-in does not read it. For the second row, any local data not covered by a specific retention rule, unlike chat history or memory notes, is kept until the user deletes it or the browser profile is wiped.